**Showing a running cost for a long research job**

A freelance developer, Tomás, runs a literature-review agent for a client and wants a dollar figure after each run. He had started writing his own price calculator from token counts.

The TypeScript Agent SDK already reports a figure: `total_cost_usd` on `SDKResultMessage`, the final result message. It is the cumulative estimated cost in US dollars. It covers the same model calls as `modelUsage`, the per-model totals that include the main loop, subagents and internal calls such as compaction, and it resets at the same points. If a call resumes a session, the number also includes the totals restored from that session's earlier calls.

```typescript
import { query } from "@anthropic-ai/claude-agent-sdk";

for await (const message of query({ prompt: "Summarize these papers" })) {
  if (message.type === "result") {
    console.log(`Estimated cost: $${message.total_cost_usd}`);
  }
}
```

Tomás should label the value as approximate, because `total_cost_usd` is an estimate and not a billing statement.